**SSH remote session data in Claude Desktop on 3P**

SSH remote sessions in Claude Desktop on third-party (3P) keep their data in the SSH user's home directory on the remote host: transcripts in `~/.claude/projects/` and attached files in `~/.claude/uploads/`. Claude Desktop also copies the transcripts to the local device, placing them in folders under `~/.claude/projects/` whose names begin with `ssh-`. To remove the transcripts, delete them on both the remote host and the device.